Claude Cowork handles multi-step tasks that are described by the result needed. Example requests include:

- "Turn the research in this folder into a one-page brief."
- "Write a status summary from last week's Slack and Linear activity."
- "Update the forecast model with the figures from these PDFs."

The user sets the working folder first, and Cowork saves the finished work there as a file.